**I told Claude Tag in our channel to remember something, but it keeps doing it the other way. Why?**

Check whether the channel's custom instructions say otherwise. What you told Claude went into channel memory, which holds facts Claude Tag saves while working in a channel. Anyone in the channel can shape that memory simply by telling Claude, with no admin involved. Custom instructions, the standing guidance Claude reads in every session at a scope, rank above memory, though. If the instructions call for bullet lists and you asked Claude to remember tables, the instructions take precedence. To change the behavior in that case, edit the custom instructions; channel members can do that for the channel scope from the Configure page unless an admin has restricted editing.